# `fallbackModel` and `--fallback-model` in Claude Code

`fallbackModel` is a Claude Code setting that configures up to three fallback models. When the primary model is overloaded or unavailable, Claude Code tries them in order. The setting was added in version 2.1.166 (June 6, 2026), and that release also extended the `--fallback-model` flag so that it applied to interactive sessions as well.